**The Asana Plugin for Claude Code**

The Asana plugin, available in the Claude plugin marketplace, is a project management integration. It links Claude Code to Asana's V2 MCP server, which is located at https://mcp.asana.com/v2/mcp. MCP stands for Model Context Protocol, and an MCP server is a service that offers tools an AI application can call. Through this connection, a Claude Code user can create and manage tasks, search projects, update assignments and track progress in Asana.

According to its marketplace listing, the plugin supplies more than 30 tools for project and task management on Asana's work management platform. The user reaches these tools with natural language commands, issued directly in the development environment.

The listing names six key capabilities:

- task creation and management
- project tracking and status updates
- user and team organization
- goal updates
- typeahead search
- section management

Two further abilities appear in the listing's description of the plugin: managing assignments and searching across workspaces. Taken together, the capabilities touch several kinds of Asana content, namely tasks, sections, projects, goals, users and teams. A developer working in Claude Code can therefore ask for a new task, check the status of a project or update a goal, and each of those requests goes to Asana through the same V2 MCP server.